A reviewer reads a pull request that changes an attribute's stored format for the second time. The conversion code handles only the most recent format, and she thinks about people who have not upgraded since the first one.

REVIEW.md for the Anthropic Terraform provider makes this a condition of any state migration. There must be an upgrader, the code that converts older state to the new schema, from every earlier `Version`, not only the latest. A `Version` raised without an upgrader from every earlier version fails the state decode outright.

She also checks the content of the conversion: every stored value has to arrive with the same meaning, with none dropped or reinterpreted. An upgrader that drops or reinterprets a value corrupts state quietly. If either condition is not met or not shown, she files a blocking finding that names the condition.